`run_tests`, the slow tool that Anthropic's async tool loop example runs in the background, has a plain custom tool definition for the Claude Messages API. It uses `name`, `description` and `input_schema`, the same three fields as the quick `list_packages` tool. The wait tool, of type `wait_20261101`, is added next to both in the `tools` list. The Python definition:

```python
{
    "name": "run_tests",
    "description": "Run the test suite of one package. A run takes minutes.",
    "input_schema": {
        "type": "object",
        "properties": {
            "package": {"type": "string", "description": "The name of the package"}
        },
        "required": ["package"],
    },
}
```